**A complaint was served today and the answer is due in 21 days under local rules. I figure the clinic plugin will count the days and log the date for me?**

That counting is yours to do. The `/deadlines` skill in the legal-clinic plugin from anthropics/claude-for-legal does not calculate deadlines from triggering events such as service of a complaint. The student works out the date using the governing rule and then logs the result. The skill gives two reasons: "Doing the math autonomously creates a liability the skill shouldn't own," and rules vary by jurisdiction and court. If you haven't done the calculation yet, you can enter `[VERIFY]` in the `due:` field, and the entry is written as `due: [VERIFY]`.